A sheet-metal shop has a drawing to quote but no CAD connection running on the estimator's machine. She assumes the workflow will halt.

The rfq-to-quote skill of Claude for Manufacturing still completes without Autodesk Fusion. Step 7, the design step, offers a hand-entered feature list, prefilled from the drawing as read, with every row cited and marked `origin: hand_entered`, for her to confirm at Gate 3. If there is no such list, step 7 is skipped, and after Gate 3 the hours ladder (routing, then recorded actuals, then geometry-derived, then first principles) starts at whatever rung exists, down to first principles, labelled. The internal sheet carries the note "Fusion not connected — no model built".